A research engineer assigns a very long analysis task to her team's issue-tracker agent on Monday morning. It finishes on Tuesday afternoon, and no comment ever appears.

With the Linear × Claude Managed Agents bridge quickstart from anthropics/claude-quickstarts, that outcome is expected. The route signature, `linear_route_sig`, which proves the bridge created a session's reply route, includes an issued-at time in its signed text. Any route older than 24 hours is refused. The limit exists so that a route whose delivery keeps failing does not stay live forever.

The side effect is that an agent run lasting more than 24 hours loses its reply. If a team's runs go that long, the fix that skill.md names is to raise `MAX_AGE_SECONDS` in `src/route-signature.ts`.